Etsy sellers sometimes get a message, a question, personalization text or a complaint written in another language. For those situations, the Claude marketplace plugin Translate Listings for Etsy offers a skill that first translates what the buyer sent, whether a message or an order note, and also writes the answer in the language the buyer uses. This skill is listed as `translate-buyer-messages`.